# Design note: environment variables for a Claude Code deployment on Amazon Bedrock

**Enabling Bedrock.** Every machine sets `CLAUDE_CODE_USE_BEDROCK=1`, the variable that turns on the integration.

**Main region.** We leave `AWS_REGION` unset wherever a profile carries the right region, since it is required only to override that region or to supply a missing one. Claude Code looks at `AWS_REGION`, then `AWS_DEFAULT_REGION`, then the active profile's `region`, and finally falls back to `us-east-1`. For the profile, it consults the shared credentials file ahead of the shared config file, as the AWS SDK does. A value that doesn't look like a region name, such as one containing a space, dot, or slash, is treated as unset, so such a typo leads to the next candidate.

**Profile selection.** `AWS_PROFILE` names the active profile, and without it Claude Code uses `default`. Machines that keep AWS files in other locations set `AWS_SHARED_CREDENTIALS_FILE` or `AWS_CONFIG_FILE`.

**Small/fast model region.** The optional `ANTHROPIC_SMALL_FAST_MODEL_AWS_REGION` overrides the region for the small/fast model on Bedrock and Mantle. On Bedrock it does nothing unless `ANTHROPIC_DEFAULT_HAIKU_MODEL`, or the deprecated `ANTHROPIC_SMALL_FAST_MODEL`, is also set. We pair it with the non-deprecated variable.

**Endpoint.** `ANTHROPIC_BEDROCK_BASE_URL` is optional and stays commented out until a custom endpoint or gateway is introduced.

```bash
export CLAUDE_CODE_USE_BEDROCK=1
export AWS_PROFILE=myprofile
export ANTHROPIC_DEFAULT_HAIKU_MODEL='us.anthropic.claude-haiku-4-5-20251001-v1:0'
export ANTHROPIC_SMALL_FAST_MODEL_AWS_REGION=us-west-2
# export ANTHROPIC_BEDROCK_BASE_URL=https://bedrock-runtime.us-east-1.amazonaws.com
```